**I'm new to thinking about career ladders, and I always assumed that moving up in engineering means running a bigger team. Does the "Back to Individual Contributor (IC)" webinar treat that as the usual view?**

It does. The claude.com listing for this guest lecture, scheduled for December 17, 2026, opens by saying that engineering leadership is commonly equated with managing people and that a bigger team is often seen as progress. Against that background, it calls Ryan Law's move "a less common route". Law went from Head of Engineering at Grab back to an individual contributor (IC) role, one without a team under him, and he is listed as Senior Principal Software Engineer at Grab.